**Sending a file from a terminal to api.anthropic.com**

From a shell, one curl command is enough to move a local file to the Claude API. Replace `/path/to/file` with the real path and have the API key in the `ANTHROPIC_API_KEY` environment variable:

```bash
curl https://api.anthropic.com/v1/files \
    -H 'Content-Type: multipart/form-data' \
    -H 'anthropic-version: 2026-10-21' \
    -H "Authorization: Bearer $ANTHROPIC_API_KEY" \
    -F 'file=@/path/to/file'
```

The command invokes `POST /v1/files`, which the Claude API reference names Upload File and places among the beta Files methods.